The project board for a supermarket chain's shelf-planning assistant has a card titled "enable safeguards" with a single assignee. That developer can't create storage buckets, and nobody has been named to look at anything after launch.

Enterprise Frontier Safeguards (EFS, in beta) on Claude Models on Google Cloud (Anthropic managed) calls for three kinds of people, so the card should become three:

| Who | Job |
| --- | --- |
| Cloud admin | Runs a setup file from the Claude Console. It creates the Google Cloud Storage bucket and a key and gives Anthropic access. |
| Organization Admin | In the Claude Console, connects the bucket, turns on EFS for each workspace and attaches any key. |
| Reviewers | Review Safety Cases afterward. |

The reviewer card is the one that stays open after setup, since that work begins once EFS is configured.